An indicative annual price for rental insurance, worked out from the rental and property details a user supplies, can be requested from within Claude. A landlord might begin by raising a worry such as a tenant who stops paying, a legal dispute or tenant-caused damage. The landlord can have the available protection explained, answer the fewest questions required for an initial suitability check, and look over those answers. The tool for this is the ARAG Spain connector, listed in the Claude marketplace as ARAG Spain Insurance Products.